Token exchange, caching and renewal are handled by the Anthropic SDK when a GitHub Actions job uses Workload Identity Federation with the Claude API. The conditions are that the federation environment variables are set on the job and that the client is constructed with no credentials. The first request triggers the swap of GitHub's JWT for an Anthropic access token, which the SDK keeps cached and renews before it runs out. The JWT comes from the path in `ANTHROPIC_IDENTITY_TOKEN_FILE`.